A freelance contractor named Tomasz is building a tool server for a logistics client and keeps needing reference material. He would like one address that lists all the documentation, and he prefers plain markdown over rendered web pages.

For v2 of the MCP (Model Context Protocol) TypeScript SDK, the package `@modelcontextprotocol/server`, the full documentation index is at this address:

```
https://ts.sdk.modelcontextprotocol.io/v2/llms.txt
```

Every page of the v2 documentation is also served as markdown at its `.md` URL, so Tomasz can start at the index, find the page he needs and fetch its markdown form. Both details appear in the SDK v2 guide of the mcp-builder skill in Anthropic's anthropics/skills repository, which adapts its own code patterns from the MCP TypeScript SDK examples on GitHub.